Kenji, a site reliability engineer at a podcast host, knows that his scheduled error report has lost its access and needs a fresh sign-in. He asks how to get the browser prompt back, since re-running setup normally reuses the stored login. His project is the Sentry triage quickstart for Claude Managed Agents (`managed-agents/sentry` in anthropics/claude-quickstarts).

The old vault credential has to be archived first:

```bash
ant beta:vaults:credentials list --vault-id <vault-id>      # find the credential ID
ant beta:vaults:credentials archive --vault-id <vault-id> --credential-id <credential-id>
./agents/setup.sh
```

The first command gives Kenji the credential ID, and the second archives that credential. The vault then no longer lists an active credential for the Sentry MCP URL, which is why `./agents/setup.sh` opens the browser again. For `<vault-id>`, he looks in `claude-lock.json` under `./vaults/sentry-triage.yaml`.